After the scopes of a Zoom app are changed, the integration should be re-authorized. Admin and account-level operations call for an additional look at app and account permissions, and in every case the token should be checked to confirm it carries the required scopes. These three checks make up the "Confirm Scope and Account Context" step of the REST API preflight runbook in the partner-built Zoom plugin, which lives in Anthropic's knowledge-work-plugins GitHub repository.